Handing a Claude Fable 5.2 migration to Claude can mean asking for a review or asking for the changes themselves. A team that only wants to gauge the impact ends its request with an instruction not to edit: `/claude-api list what breaks moving to claude-fable-5-2. Don’t edit code.` A team ready to have an existing project converted enters `/claude-api migrate this project to claude-fable-5-2`. Both requests go through the `/claude-api` command.